**Questions and answers about the AutoRFP.ai connector for Claude**

*How does the marketplace listing sum up the connector?*
It presents the connector as a way to do three things in Claude: search an RFP (request for proposal) content library, check live project status, and draft with approved answers.

*What can a user learn about work in progress?*
A user can ask Claude what's outstanding across current RFP projects and can have it list the questions still waiting on answers. Neither request means leaving the conversation.

*How much of the content library can be searched?*
The listing says that every record in the content library can be searched, also from within the conversation.

*Where does drafted text come from?*
The AutoRFP.ai listing says that users draft with content their team has already written and approved. By its account, Claude works from the team's reviewed answers, for what it terms an "accuracy-first response."

*Which writing tasks does the listing name?*
It names three: answering a security questionnaire, building a proposal section, and replying to a due diligence questionnaire, also called a DDQ.

*Which tools does the connector provide?*
There are seven: `get_project`, `list_content`, `list_content_usage`, `list_projects`, `list_requirements`, `list_tags` and `search_content`.